**I have a long dependency-audit prompt I run at irregular times. Can Claude Code Desktop store it without running it on a timer?**

It can. Save the prompt as a local scheduled task and set its schedule to **Manual**. A Manual task has no schedule at all, so nothing happens until you click **Run now** on the task's detail page. That makes it a handy place to keep a prompt you trigger on demand.

Manual is available in the full-page form and in a task's **Edit** form. If you create the task through the **New scheduled task** dialog with **Only on this computer** turned on, Manual isn't listed there, so create the task first and then switch the schedule in Edit.